**I only have a few hours here and there. Where do I find MCP infrastructure tasks to pick up? Is there a board?**

Start with GitHub issues. The Model Context Protocol (MCP) Infrastructure Working Group tracks its tasks as issues in the relevant repositories, and contributors can take them on according to their availability, so limited time isn't a barrier. As for a board, the group's charter plans a shared GitHub Project board for priorities, owners, status and target dates. The charter describes it as something to be created and linked afterwards, so don't count on finding it yet.